Turns that finish without a safety classifier's refusal leave one field empty in Claude Managed Agents. For all such turns, the value is `null`, and the field is `stop_details`. A log viewer that prints refusal information for each `session.status_idle` event should expect this on every unrefused turn and shouldn't treat it as missing data. Deciding that a turn was not refused still requires a look at `stop_reason.type`, which can say `refusal` as the only indication.